**Email to a partner whose API key runs in our sandboxes**

*Subject: your organization ID and our Managed Agents sandboxes*

Hello Priya,

One script in our `limited` cloud sandboxes on Claude Managed Agents (beta) calls the Claude API with your company's key, and we couldn't find a way to move that call out. We plan to add your organization to our trusted organizations list, after which your API keys and access tokens work in our sandboxes just as ours do. The list is open to us: our organization doesn't have HIPAA readiness on, isn't on Claude Platform on AWS or Claude Models on Google Cloud (Anthropic managed), and isn't a K-12 school or district.

The setup needs no action on your side. One of our admins enters your organization ID under **Trusted organizations for sandboxes** on the Claude Console's Security page (platform.claude.com/settings/security), which accepts up to 20 IDs. We then start new sessions, since running sandboxes don't pick up the change.

Three consequences are worth knowing:

1. Calls made with your credentials follow your organization's data retention, encryption and region settings.
2. Our agent's tool settings, approvals and budget don't cover those calls. They wouldn't cover calls that sandbox code makes with our own API key or access token either, which is why we aren't swapping your key for ours.
3. Malicious code in a sandbox could send our data to your organization. We accepted this because we trust you with everything those sandboxes hold.

A second script makes a call that Anthropic lists as failing with a key from any organization. It still works today, but trust doesn't exempt it, so we are relocating it. We're also moving calls that use keys from other organizations we haven't trusted.

Regards,
Tomás